Before her team adopts a Claude plugin for analytics, a product manager wants to see which of its operations create or remove things in the business definitions, as opposed to only reading them. The plugin is WisdomAI, listed in the Claude marketplace with the tagline "Trustworthy answers from your governed enterprise data." Its listed tools include two draft tools:

```
create_domain_draft
get_domain_draft
```

They also include four deletion tools with domain in the name:

```
delete_domain_knowledge
delete_domain_metric
delete_domain_relationship
delete_domain_synonym_set
```

By name, the deletion tools cover knowledge, metrics, relationships and synonym sets. The WisdomAI tool list has one further delete tool outside this group, `delete_reviewed_query`, which she adds to her notes.